Every morning, an alerting bot at a software consultancy posts the same warning about one security control whose stored event and current result disagree. The channel has started ignoring it.

The Claude Compliance API's daily Security posture check silences repeats with a placeholder, a record standing in for what the endpoint or the stored Activity Feed activities lack. Three decision-table rows share one rule: row 9 (stored `accepted_risk`, `attestation` `null`, and `status` `passed`, `matches_profile`, or `exceeds_baseline`), row 11 (the store lacks a `control_failed` attestation), and row 15 (an attestation most likely cleared).

These placeholders are keyed on the control alone. While one is unresolved, the bot flags nothing more for that control. It resolves the placeholder when a newer activity arrives, when the attestation shows in the response, or when two runs in a row fit another row.